A weather-alert service already had an OpenAPI description of its backend, so its developer lifted a schema from there and sent it to the Claude API. Back came a 400 error that named `nullable`.

The cause is that `nullable` belongs to OpenAPI and isn't part of JSON Schema. Structured outputs, which make Claude's replies follow a schema, reject most such nonstandard keywords, and the error identifies the offending one. A custom keyword like `x-order` fails the same way. These keywords often arrive unnoticed from Pydantic's `json_schema_extra`, Zod's `.meta()`, ArkType's `.configure()`, or an MCP server's schema sent as a strict tool. For this raw schema, the developer deletes the named keyword and expresses the nullable field as `"type": ["string", "null"]`. Rules and limits on Claude 5.5 and earlier models differ in places.